`org_api_key_limit_exceeded` is a Claude API error code that comes with HTTP status 400. It means that the organization has reached its limit of active API keys. The error's `details` field is an `OrgAPIKeyLimitExceededErrorDetails` object, which contains the same code:

```
error_code: "org_api_key_limit_exceeded"
```